Polymorphic zero-knowledge debugging is the name Wiz's team gives to a technique developed by engineer Liron Levin while fixing the company's Go PDF library. Levin asked Claude Code to generate a diagnostic tool that extracts only structural, non-sensitive information about a problematic file. He ran the tool in a secure sandbox environment and fed the redacted output back to Claude. Anthropic's customer story says that over five to ten iterations per file, Claude identified and fixed bugs without ever seeing customer data, and the team resolved 20 to 30 distinct issues this way.